An IT director at a utility company has a patchwork of internal platforms, some to be rebuilt, some updated and all of them kept running, and she would prefer one engineering partner for the lot. Accion Labs, a Select-tier service partner on the Claude Marketplace, describes itself as "an AI-led Innovation Engineering company" that helps enterprises build, modernize and operate software and digital platforms. It says it combines AI, data, cloud, automation and digital engineering to deliver secure, scalable solutions that accelerate business transformation. The three verbs in its description, build, modernize and operate, line up with the director's three kinds of work, and the listing places Accion Labs among the experts available for rolling out Claude.